**Q: I spend my day in GitHub and would rather not open the AWS console every time. Can I follow what the agent in Anthropic's riv2025-long-horizon-coding-agent-demo is doing from there?**

Two of the observability signals that the repository's LEARNINGS.md marks as working show up in GitHub. The first is issue comments: `bedrock_entrypoint.py` posts one when an agent session starts and another when it completes. The second is commits on the `agent-runtime` branch, which are pushed by a post-commit hook and by a periodic push loop.

The demo builds full-stack applications from GitHub issues using AWS Bedrock AgentCore and the Claude Agent SDK. It was made for AWS re:Invent 2025, and the repository is archived and no longer maintained.